A sub-agent, a specialist that the main agent delegates to, may be useful only when certain tool categories are available. Anthropic's Agent SDK workshop (anthropics/agent-sdk-workshop, Python) offers an optional way to record this: pair the sub-agent's name with a list of the categories. If it depends on no tools, the list is empty, as in `"translator": []`. These pairs are entries in the following dict:

```python
SUBAGENT_REQUIRES: dict[str, list[str]]
```